**`TaskUpdateOutput` in the TypeScript Agent SDK**

`TaskUpdate` returns the result of updating a task as `TaskUpdateOutput`. Three fields are always present: `success`, `taskId` and `updatedFields`, an array naming the fields that changed. Two are optional: an `error` string and a `statusChange` object with `from` and `to` strings. In Claude Code v2.1.268 and later (SDK v0.3.268 and later), the tool is available by default only on Claude Opus 4.7, Claude Sonnet 4.6, Claude Haiku 4.5 and earlier models, with an opt-in needed elsewhere.

```typescript
type TaskUpdateOutput = {
  success: boolean;
  taskId: string;
  updatedFields: string[];
  error?: string;
  statusChange?: {
    from: string;
    to: string;
  };
};
```